A script that begins by posting to `/v1/sessions`, with no agent created yet, has the order wrong for Claude Managed Agents. The session request has to point at an existing agent, and there is nothing to point at until one has been made. Under the `managed-agents-2026-04-01` beta, the sequence is always the same:

```text
1. POST /v1/agents    -> { "id": "agent_abc123", ... }
2. POST /v1/sessions  with "agent": "agent_abc123"
```